A product launch has wrapped up, and Lucia's project-closing script should now switch Claude off in the launch's Slack channel. She assumed that she would have to fetch every existing setting and send the whole set back.

That isn't needed with the Claude Tag API, which is in beta for organizations on a Claude Enterprise plan. An update contains only the settings to change. She posts to the channel's path, where `CHANNEL_ID` is the `slch_` ID returned at setup:

```bash
curl -X POST \
  "https://api.anthropic.com/v1/organizations/claude_tag/slack_channels/$CHANNEL_ID" \
  -H "content-type: application/json" \
  -H "x-api-key: $ANTHROPIC_API_KEY" \
  -H "anthropic-version: 2026-10-21" \
  -H "anthropic-beta: experimental-claude-tag-2026-10-21" \
  -d '{"settings": {"enabled": false}}'
```

This request turns Claude off in that channel. One exception applies: if the channel is shared across Enterprise Grid workspaces, Lucia has to use other controls to keep Claude out of it.